**I've built plenty of initiation reports but not with Anthropic's initiating-coverage skill. Does its template dictate chart types for growth, margins and cash flow, or is that my call?**

The template in the anthropics/financial-services repository specifies them. Revenue growth is a line chart of historical revenue with annotations for key milestones and growth % labels. Gross margin is also a line chart, annotated with margin drivers such as scale, pricing and mix. Operating margin leaves a choice between a waterfall from gross margin to operating margin and a line chart of the EBITDA margin trend. Free cash flow (FCF) is a bar and line combo chart, with bars for FCF and a line for FCF margin %.